Testing prompt support in the Claude Academy course's example Model Context Protocol (MCP) client, from the course on Claude with Google Cloud's Vertex AI, is done through its command-line interface. The user sees available prompts listed as commands, selects one, and fills in whatever arguments it requires, such as a document for the "format" prompt. The keystroke that brings up this list of commands is a forward slash.